Plugin shares in the Claude API's Plugins API (Claude Enterprise organizations only) are read-only. A share makes a member-owned Plugin available to the whole organization, an RBAC Group, or one member. The API can list shares through List Plugin Shares, `GET /v1/organizations/plugins/{plugin_id}/shares`, but members give and withdraw them in claude.ai. Each share that the endpoint returns was given by the Plugin's `owner`.